The `/cold-start-interview` skill of the litigation-legal plugin opens with a fork-first preamble, an introduction of 3-4 short lines that asks the user to choose quick or full setup before the interview begins. Quick setup is presented as taking 2 minutes. It captures the user's role (in-house, firm associate or solo), practice setting, side default (plaintiff or defense) and active matter count, and supplies working defaults for risk calibration, house brief style and privilege conventions.